**Q: I assumed the IP Author plugin for Claude just exposes one generic search tool and everything else is prompting. Is that how it's built?**

That assumption is mistaken. IP Author, a patent search and analysis plugin in the Claude marketplace, does have a tool named `search`, but it lists several other search and analysis tools beside it:

- `prior_art_search`
- `freedom_to_operate`
- `landscape`
- `landscape_status`
- `evidence_of_use`
- `sep_analysis`
- `examiner_compare`
- `filewrapper_search`

Counting `search`, that makes nine. Several of the names match capabilities that IP Author's listing describes: guided prior-art, freedom-to-operate, patent-landscape, evidence-of-use and SEP-essentiality workflows (SEP means standard-essential patent), and examiner comparison.